The `wait_20261101` entry in `tools` stays required after the async work is done. With async tools on the Claude Messages API (Claude Opus 4.8 and newer models), any request whose `messages` contain a running result or a late result must have an entry for the wait tool. A running result is a `tool_result` block with `status: "running"`, and a late result is a further `tool_result` block sent afterward for the same call. The rule holds even when every call has ended, so keep the entry on each later request that sends `tools`.

```json
{ "type": "wait_20261101", "name": "wait" }
```